**What's `anthropic.Int` doing in this listing call?**

*I inherited a Go service that lists Claude message batches, and it has `anthropic.Int(20)` buried inside a struct. I'm still learning the SDK. Which struct is that, and should I simplify it to a bare number?*

Leave the helper in place. The struct is `anthropic.MessageBatchListParams`, which holds the parameters for listing message batches in the Claude Go SDK. Its `Limit` field is set through the `anthropic.Int` helper, so the field is written as `Limit: anthropic.Int(20)`.

```go
params := anthropic.MessageBatchListParams{Limit: anthropic.Int(20)}
iter := client.Messages.Batches.ListAutoPaging(ctx, params)
```

To use a different limit, change the number inside `anthropic.Int(...)`. The rest of the listing code stays the same: loop with `iter.Next()`, read `iter.Current()`, and check `iter.Err()` afterward.